**Does refusal handling get added when I move to Claude Sonnet 5.6?**

*I've never thought about the model declining a request. Will the migration in Claude Code deal with that?*

Yes, in two parts. First, `/claude-api migrate` (from the `claude-api` skill) adds a check for `stop_reason: "refusal"` ahead of any read of the response content, and it updates fallback code written against earlier preview shapes.

Second, for certain target models it adds code that retries refused requests. The retry uses server-side fallback (typically `fallbacks: "default"`), the SDK middleware, or a fallback credit. Claude Sonnet 5.6 qualifies. The complete set of targets:

- Claude Sonnet 5.6 and Claude Sonnet 5.5
- Claude Opus 5.6, Claude Opus 5.5 and Claude Opus 5
- Claude Fable 5.2, Claude Fable 5.1 and Claude Fable 5